# Reading One Skill Through the Claude API: The Get Skill Operation

The Claude API exposes skills as resources under the `/v1/skills` path. When an application already holds the identifier of a skill and wants that skill's record, it uses the Get Skill operation. The request is an HTTP `GET` to `/v1/skills/{skill_id}`, and the reply is a single Skill object.

The only path parameter is `skill_id`. It is a string that serves as the unique identifier for the skill. Anthropic warns that the format and length of these IDs may change over time, so an ID is best stored and passed back exactly as it was received. A program that assumes a fixed number of characters or a fixed pattern depends on something that is not guaranteed.

Two request headers are defined for the operation, and both are optional strings. One is `anthropic-version`, which the curl examples set to `2026-10-21`. The other is `anthropic-workspace-id`.

A successful call returns HTTP status 200 with a JSON body. The example Skill object for this endpoint carries seven fields:

- `id`
- `created_at`
- `display_name`
- `latest_version_id`
- `source`
- `type`
- `updated_at`

Put together, the operation has a small surface: one path parameter going in, two optional headers alongside it, and one Skill object coming back for the ID that was named in the URL.